`save_document_for_extraction(doc_ref_id)` is the local file write tool in mcp-server-fhir, part of the `healthcare` plugin in anthropics/healthcare. It has no `readOnlyHint` annotation, so it prompts. The tool writes a binary attachment to a server-chosen tmpdir file with mode 0600 and returns the path for an external extractor, the plugin's `doc-extract` skill, which includes OCR. The caller deletes the file afterward. Any content type is accepted: unknown ones receive a magic-byte-sniffed or subtype-derived extension, and the extractor decides what to do with them.